Before a design review, the lead on a software QA agent that runs test tools for hours must explain which components shrink the history. She has sketched a token counter, a summarizer service and a step that resumes the task.

With threshold compaction, a beta feature of the Claude Messages API, those jobs run on the server inside one request. The API performs four steps:

1. It detects that input tokens have reached the trigger threshold.
2. It generates a summary of the current conversation.
3. It creates a `compaction` block containing that summary.
4. It continues the response with the compacted context.

Her team enables this with the beta header `compact-2026-01-12` and a `compact_20260112` edit in `context_management.edits`; the threshold defaults to 150,000 input tokens. The client's step comes afterward: append the response to the messages for the next request.